**Decision guide: choosing a playbook side in the Commercial Counsel plugin**

A playbook, in the Commercial Counsel plugin (`commercial-legal`) from Anthropic's claude-for-legal repository, is the set of contract positions a team takes. The plugin's cold-start-interview skill first asks what the company does. It calls this the single most important context, since a SaaS vendor, a hardware distributor and a services firm have completely different playbooks. It later asks which side to calibrate for, because the side changes risk appetite, standard and fallback terms, approval thresholds, liability caps and indemnity direction.

**Choose sales-side if the company sells its products or services.** The company is the vendor, usually on its own paper. The skill records `**Active side:** sales` at the top of `## Playbook`, writes the Part 2 playbook answers to `### Sales-side playbook`, and frames questions as "what's the cap we offer."

**Choose purchasing-side if the company buys from vendors or suppliers.** The company is the customer, usually on the vendor's paper. The line becomes `**Active side:** purchasing`, answers go to `### Purchasing-side playbook`, and the question becomes "what's the cap we accept from vendors."

With either single choice, the unused subsection keeps a pointer:

```
*[Not configured — run /commercial-legal:cold-start-interview --side <side> to build it]*
```

**Choose both if the company does both.** The sales-side playbook is built first, as it is usually the smaller surface, being mostly the company's own paper. The user then runs `/commercial-legal:cold-start-interview --side purchasing`. Until that second pass is complete, the active side reads `sales` with a note that purchasing is pending, and `**Active side:** both` is recorded once both are populated.

According to the skill, the plugin's review skills check a contract only against the matching side's playbook and never apply a sales-side position to a purchasing-side contract or the reverse.